**Check for updates on releases.claude.com** is a Claude for Government setting that was added in release 2026.10.22.1. It sits under Config > Compliance and telemetry and is meant for networks that block `api.anthropic.com`. The setting is off by default, so an admin has to turn it on, and it needs Claude Desktop 1.26832.0 or later.